**After deleting a secret from a conversation's history**

Deleting a secret, personal data or injected text from a Claude API conversation is an edit, and the beta setting `prefix_mismatch_behavior: "drop_block"` is not enough afterward because the affected thinking stays in your stored history. Cut it out yourself, from the block named in the 400 through each subsequent `thinking` and `redacted_thinking` block, and never put them back. A history with `role: "system"` messages or back-to-back same-role messages needs every such block removed. The same manual removal serves when thinking is off or the setting cannot be sent.